A user who has already built an agent on Vapi, Retell, ElevenLabs or Bland can import that agent from Claude. Those four are the import sources named for the ThunderPhone connector, which brings the existing agent into ThunderPhone, a voice AI platform for phone agents that answer and place real calls.